**A tiny request body with an unchanged bill**

A Claude API request can drop from megabytes to under a kilobyte while its token count stays where it was. That happens when earlier turns live on the server: the client no longer transmits them, yet the model reads all of them for each reply. The gain is in upload time only. This is the trade offered by message threads (beta), and the Claude Cookbook's November 2, 2026 experiment on Haiku 5.5 found identical cost whether or not a thread was used.